The effort value `xhigh` has to be passed explicitly on Claude Opus 4.7 and Claude Opus 4.8. It is the level to start with for coding and agentic use cases, yet the API uses `high` when a request names no level. Whatever value the request sends replaces that default. A Messages API request body would include these fields, with a large `max_tokens` to match the level:

```json
{
  "model": "claude-opus-4-8",
  "max_tokens": 64000,
  "output_config": {"effort": "xhigh"}
}
```

Effort guidance written for Claude Opus 4.7 holds for Claude Opus 4.8 as well.